**The clock on a pending call**

*Queue-based architecture question:* We push tool calls onto a job queue and reply whenever a worker frees up. Is there a deadline when the call came from Claude's code?

*Answer:* There is: about 4 minutes. With programmatic tool calling on the Claude API (code execution tool `code_execution_20260120` or later), Claude's code waits on your `tool_result`. If it hasn't arrived in that window, the pending call raises a `TimeoutError` inside the running code:

```text
TimeoutError: Calling tool ['query_database'] timed out (no response after 270s).
```

Claude receives that text in `stderr`. On supported models such as `claude-opus-5-6`, Claude typically retries the call, so your queue may see it again. A retry is the typical outcome, not a guaranteed one.